**Is `cosign verify` alone enough for an MCP tunnel release, and which identity do I pin?**

You need two checks per artifact: `cosign verify` for the signature and `cosign verify-attestation --type slsaprovenance1` for the provenance. With cosign 3 or later, run both on the chart and the two images of the Claude Enterprise tunnel stack, taking the digests from the MCP tunnel releases page:

```bash
(
  set -- \
    --certificate-identity-regexp '^https://github\.com/anthropics/(mcp-gateway|tunnel)/\.github/workflows/publish\.yml@refs/heads/main$' \
    --certificate-oidc-issuer https://token.actions.githubusercontent.com
  for REF in \
    us-docker.pkg.dev/anthropic-public-registry/charts/tunnel@<chart-digest> \
    us-docker.pkg.dev/anthropic-public-registry/images/tunnel-gateway@<gateway-digest> \
    us-docker.pkg.dev/anthropic-public-registry/images/tunnel-client@<client-digest>
  do
    cosign verify "$@" "$REF" > /dev/null &&
      cosign verify-attestation --type slsaprovenance1 "$@" "$REF" > /dev/null &&
      echo "Verified $REF" || exit 1
  done
)
```

The two flags after `set --` pin the signing identity and the OIDC issuer. Deploy only if three `Verified` lines print.